**Compaction isn't an option in my setup. What happens if I prune anyway on a model with preserved thinking?**

Taking a screenshot out of a computer use history invalidates every thinking block that sits after it in that history. Sending those blocks again can get a 400 error from the Claude API, so deleting the image alone isn't enough.

When on-demand compaction (beta) is unavailable to you, prune several screenshots at a time and drop the thinking blocks that became invalid. Suppose the earliest screenshot you remove comes from turn 4 of 30: all thinking already recorded after that screenshot has to go. There is a cost, because Claude carries on without that reasoning, and this can mean more output tokens.